**What URL and auth do I use to update an external key on Google Cloud (Anthropic managed)?**

*On the Anthropic-managed Google Cloud setup. Need the endpoint and token for editing an external key.*

For Google Cloud (Anthropic managed), the Update External Key call goes to `claude.googleapis.com`, with your project in the path and the usual `/v1/organizations/external_keys/` route after `claudeOrganization/invoke`. The bearer token comes from `gcloud auth application-default print-access-token`:

```bash
curl https://claude.googleapis.com/v1/projects/$ANTHROPIC_GOOGLE_CLOUD_PROJECT/locations/global/claudeOrganization/invoke/v1/organizations/external_keys/$EXTERNAL_KEY_ID \
    -H 'Content-Type: application/json' \
    -H 'anthropic-version: 2026-10-21' \
    -H "Authorization: Bearer $(gcloud auth application-default print-access-token)" \
    -d '{}'
```

The update is partial, so include only the fields to change in the body. `display_name` is always editable, `geo` and `provider_config` lock once a workspace references the config, and a Google Cloud key's provider and `key_name` cannot be changed at all.